**What does "agent-shaped" mean?**

In the playbook from Anthropic's forward deployed engineering (FDE) team, a good agent-shaped use case both leverages the reasoning capabilities of models and provides the business with real impact. The team tests this with its "should this be an agent?" checklist, which it applies only once simpler options are ruled out. The checklist has two halves. Technical shape asks, "can an agent do this work well?" Commercial shape asks, "should we build it?" When the answer across the checklist is yes, or mostly yes, the FDE team advises an agent build.